**Agent or session: where a grant-protected MCP server goes**

Leave out the `auth` field, give the exact URL, include the toolset, and put the entry in the agent's definition instead of the session's. That is how a developer declares an MCP server when a self-hosted Claude Managed Agents server will fetch the agent's OAuth access token itself. The mechanism that calls for this shape is workload authorization grants, a beta feature in which the server signs a grant identifying the agent.